**Organization settings > Connectors: enabling Microsoft 365 in Claude**

Organization settings > Connectors is where a Claude organization Owner turns on the Microsoft 365 connector for a Team or Enterprise plan. The Owner clicks "+ Add," then "All available," finds Microsoft 365, and clicks "Add to your team." This step doesn't exist on Free, Pro, Max, and Ultra plans. Users on those plans with a work or school account go to Customize > Connectors, find Microsoft 365, click "Connect," and pick "Work or school account" if asked, provided their Microsoft Entra tenant has granted consent.